**One set of choices, several spellings: storage and key settings for Enterprise Frontier Safeguards**

Creating an Enterprise Frontier Safeguards (EFS) workspace on Claude Platform involves two storage settings and an optional key. An admin meets them as selections in the Claude Console, and a developer meets them as fields in an Admin API request. Knowing both vocabularies helps when the two people compare notes.

*In the Console,* **Create workspace** on the Workspaces page is where you select **Enterprise Frontier Safeguards**, your bucket for both storage settings, and your customer-managed key if you have one. The flow may also ask about your end users. The test for promptable and non-promptable offerings supplies the answer. After **No**, you either pick a user profile for your whole application or let setup create one, which sends your answer to Anthropic.

*In the Admin API,* the bucket goes in `safeguards_storage` and again in `transcripts_storage`, and the key goes in `external_key_id`. The SDKs rename these fields by language:

- **Java:** `safeguardsStorage`, `transcriptsStorage`, `externalKeyId`
- **PHP:** `safeguardsStorage`, `transcriptsStorage`, `externalKeyID`
- **C#:** `SafeguardsStorage`, `TranscriptsStorage`, `ExternalKeyID`
- **Go:** `SafeguardsStorage`, `TranscriptsStorage`, `ExternalKeyID`

Java and PHP are easy to confuse, because they differ only in the last letter of the key field.

Two cautions apply to the values. Use one bucket for the pair of storage fields, since a mismatch can stop delivery of Safety Cases and of Transcripts, the readable copies of prompts and responses. Treat the key as final, because a customer-managed key stays attached permanently. These steps are for companies that hold the bucket themselves, and they're skipped when all customers hold their own key and bucket.